Priya, a product manager, spends her first hour skimming Slack and Gmail, her Fridays copying figures out of Google Drive, and the gaps between checking what competitors announced. She wonders how much of that repeating work Claude could take over.

Scheduled tasks in Claude Cowork, which run described work on a recurring schedule, have access to connected tools, skills, and installed plugins. Common uses match her week:

- **Daily briefings** summarize the past 24 hours of messages, emails, or calendar events from connected apps such as Slack or Gmail.
- **Weekly reports** compile data from Google Drive, spreadsheets, or connected tools into a formatted summary.
- **Recurring research** tracks topics, competitors, or industry news.
- **File organization** periodically sorts, cleans up, or processes files in a folder she chooses.
- **Team updates** generate status updates or standup summaries from connected project management tools.

Priya connects the apps she needs and schedules one task per job.